# Direct SDK Calls Compared with the UI Toolkit in Zoom Video SDK Apps

A Zoom Video SDK application has to handle two jobs: the session lifecycle (the ordered stages from creating a client to leaving) and rendering (putting participants' video on screen). The lifecycle reference in the Zoom plugin, a partner-built Claude plugin in Anthropic's `knowledge-work-plugins` repository, describes these jobs and adds separate notes for apps that use the UI Toolkit.

**Working with the SDK APIs directly**

The application follows the canonical sequence itself. It creates the client, calls `init`, and then calls `join`. With the join done, it obtains the stream through `getMediaStream`. Next it starts audio and video and renders according to events. At the end it leaves the session and cleans up.

Because rendering is driven by events, the application sets up listeners for join and leave events and for peer video state changes. When a peer starts video, the application attaches a video element, and when that peer stops video, it detaches the element.

**Working with the UI Toolkit**

Here the reference's advice is to let the Toolkit manage most lifecycle and rendering work. The word is "most", and custom needs are treated separately. For those, the developer should confirm whether the Toolkit exposes the capability or whether the underlying SDK APIs are required.

Snapshot and screen-share detection are the two examples of custom needs that the reference names. It does not say which route either one takes. A developer adding screen-share detection to a Toolkit-based app therefore checks what the Toolkit exposes before deciding whether to call the SDK APIs underneath it.